**Reviewing a contract as the vendor**

Counsel acting for the selling side need to say so when asking for a review. Once the user flags that they are the vendor, "the review flips the playbook polarity," in the words of the plugin's README. The flag matters because the working assumption in most reviews is that the user is the customer. This default belongs to the Commercial Counsel plugin, published as `commercial-legal` in Anthropic's claude-for-legal GitHub repository.